Last quarter, a recruiting tool's job-ad generator let employers pick options from menus while Claude wrote the ad. The team classified it as non-promptable on Claude Platform, meaning the instructions, the output, or both are reliably limited. The next sprint adds a "make it sound like..." box under each draft.

That change calls for a new classification before it ships, because the feature could become promptable, with open-ended instructions and output. Classify an offering again before you:

- add a chat box, a custom instructions field, or an API
- show Claude's output in a place that previously showed only your own data
- let people edit or extend a result by prompting
- accept a new kind of content, such as links or file uploads

The rewrite box lets employers edit a result by prompting, so it triggers the review.